Mei, a regulatory affairs manager, supplied her company's own protocol layout at the start of a project and wonders whether a bundled layout might override it.

In the clinical-trial-protocol skill for Claude Code (Anthropic's `anthropics/healthcare` repository), the Step 2 Clinical Protocol Foundation subskill gives a user-provided template from Step 0 first priority. It tells Claude to read `waypoints/intervention_metadata.json` and check the `user_provided_template` field. If `user_provided_template.provided` is `true`, Claude is to verify that the file at `user_provided_template.file_path` exists and is readable. If the file is valid, it becomes the template, and the choice is recorded:

```json
{
  "protocol_template": "[user_provided_template.file_path]",
  "template_source": "user_provided"
}
```

Mei then sees "✓ Using custom template: [file_name]", and the subskill skips ahead to reading the template.